Each month a marketing coordinator sets up a product presentation on Zoom by hand, and she asks an engineer to script the scheduling, editing and removal. The Zoom Meetings API reference in the Zoom plugin of Anthropic's knowledge-work-plugins repository splits this work across two kinds of path. Creating and listing happen per user, and everything about one existing webinar uses its ID:

```
POST   /users/{userId}/webinars       webinarCreate
GET    /users/{userId}/webinars       webinars
GET    /webinars/{webinarId}          webinar
PATCH  /webinars/{webinarId}          webinarUpdate
DELETE /webinars/{webinarId}          webinarDelete
PUT    /webinars/{webinarId}/status   webinarStatus
```

The right column holds the operation IDs, the names that identify each call. The engineer should note that an edit uses PATCH on the webinar itself, while a status change has its own `/status` path and uses PUT. All paths follow `https://api.zoom.us/v2`.